**Retrospective: four wrong assumptions in a channel provisioning job**

A team wrote a Python job against the Claude Tag API (beta, Claude Enterprise only) to prepare Slack channels for Claude Tag, where Claude answers mentions as a teammate. The core call was this:

```python
client = anthropic.Anthropic()

channel = client.beta.organization.claude_tag.slack_channels.create(
    slack={"workspace_id": "T01ABCD2EFG", "channel_id": "C05HJKL6MNP"},
    settings={"instructions": "Answer in the language of the question."},
)
```

The call takes Slack's workspace ID and the channel ID shown in the channel's details in Slack. It was correct, but the team's expectations around it were not.

**"Running it twice is harmless."** The second run replaced instructions that had been stored on the channel in between. On a channel that is already set up, `create` replaces every setting included in the request. Settings left out of the request keep their values.

**"Claude will show up in the channel."** It did not. Setup registers the channel with an API ID and stores settings, and it stops short of adding Claude to the channel in Slack.

**"We can keep using `C05HJKL6MNP`."** The job had discarded the response. That response is a `slack_channel` object whose `id` begins with `slch_`, and later changes to Claude Tag settings must send that value instead of Slack's ID. The job now saves `channel.id`.

**"`enabled` tells us the status."** The dashboard showed `null` as "off." A `null` value means that the channel inherits whether Claude is on, so the job now reads what applies in the channel before reporting a status.